Dev has just taken over marketing at a recipe subscription company and inherited a Pinterest ad account full of campaigns he did not build. The company's goal is new subscribers, and he cannot tell whether the existing campaigns are serving that goal.

Pinterest Ads Optimizer - Automations.app, a plugin in the Claude marketplace on claude.com, includes a skill for this named pinterest-ads-campaign-audit. It audits Pinterest Ads campaign and ad group performance against the business objective. In Dev's case, that objective is subscriber growth, so performance is measured against what the company is trying to achieve, at both the campaign level and the ad group level.

He adds the plugin through "Add to Claude" on its listing and uses pinterest-ads-campaign-audit. The skill is one of the plugin's 12 read-only Pinterest Ads skills.